**Once my facts match the intake notes, I can take my `/legal-clinic:draft` output to the professor, right?**

Not yet. The student review checklist in that skill's output, from Anthropic's claude-for-legal repository, has you check every fact against the client's actual documents, not just the intake notes. Before showing the professor, you also read the whole draft. Each [VERIFY] flag, which marks an assertion needing a check, gets resolved with research or struck. Each [FACT NEEDED] flag, which marks a missing fact, gets filled with verified information, or the section is removed. You then assess whether the legal theory is the right argument, confirm caption, service and format against current local rules, and complete your clinic's supervision step.